Enterprise-only administrative endpoints are those that Claude Enterprise (claude.ai) organizations can call and Claude Console organizations cannot. They cover groups, custom-role reads, Claude Academy enrollments, the Spend Limits API, and the Plugins API. Three more are Enterprise-only and in beta: the Claude Tag API, the project tag endpoints, and the Claude Code Managed Settings API. The IP allowlist endpoints are in beta too, but they are not exclusive, because both Claude Enterprise and Claude Console organizations can use them.